**Getting multi-search investigations on your plan and device**

Someone who pays for Claude Pro, Max, Team, or Enterprise and wants Claude to investigate a question through a series of searches has access to a feature built for that job. It can be used from a browser through Claude on the web, from a computer through Claude Desktop, and on the go through Claude Mobile. The feature is called Research, it is offered on those four paid plans, and it needs web search enabled to run.